**The comment field on Claude Code permission prompts**

The comment field lets you attach a note to Claude when you approve or deny a single action. To open it, move to **Yes** or **No** on the permission prompt and press `Tab`. Most prompts support it, including those for Bash, PowerShell, files, and MCP tools. WebFetch prompts and browser prompts have no comment field. Options that allow the action for the rest of the session, or that save a rule, don't take a comment either.